**Moving my Claude API curl script into CI: reuse my ant login?**

*My smoke test calls the Claude API with curl and gets its bearer token from the `ant` CLI, where I logged in with `ant auth login`. It runs nicely on my laptop. I figured I'd do the same thing in our CI pipeline. Is that the right approach?*

For CI, use Workload Identity Federation to authenticate Claude API calls. That is the method to pick for a pipeline, in place of the credentials from `ant auth login`.

Your laptop setup can stay as it is. There, the script can keep taking the active profile's token from `ant auth print-credentials --access-token` and sending it in the `Authorization` header.